The monthly spend cap on Claude Models on Google Cloud (Anthropic managed) applies to the Start, Build, and Scale usage tiers, each of which carries one. Once an organization reaches its cap, API usage pauses until the following month. Raising the cap, or getting access back earlier, is done by requesting higher limits. In the Claude Console's **Request higher limits** form, mention the higher cap in **What are you building, and why do you need higher limits?**.